An electrician checks his morning summary and asks why a notice that came in yesterday sits above a vendor's question from an hour ago. The inbox-manager skill in Anthropic's Small Business plugin tells Claude to order the "Needs you" bucket, which holds mail the owner personally has to act on, by consequence and not by arrival time. The question applied to each item is what happens if it is missed for 24 hours. The triage rules give this example: a license lapsing on Friday outranks a vendor question from an hour ago, even though the vendor email is newer. The electrician's notice comes first because a day's delay on it would cost more.